**Is `thinking={"type": "adaptive"}` redundant on newer Claude models?**

*Code review question. A PR deletes the adaptive thinking line from our Python request to Claude Opus 5.6. Does behavior change?*

The thinking mode stays the same. On Claude Opus 5+ and Sonnet 5+, a Claude API request that omits the `thinking` parameter entirely gets adaptive thinking, so this call uses it:

```python
with client.messages.stream(
    model="claude-opus-5-6",
    max_tokens=64000,
    messages=[{"role": "user", "content": "Analyze this problem"}]
) as stream:
    message = stream.get_final_message()
```

Check one thing before approving. If the deleted line included `"display": "summarized"`, you lose the thinking summary, because display defaults to omitted (empty thinking text) on these models. For Opus and Sonnet versions from 4.6 up to but not including 5, keep setting adaptive explicitly.